**Where Claude's reasoning and its tool call appear in a Wolfram Alpha request**

Claude's explanation of why it wants a lookup and the lookup request itself arrived as separate items in one response when the April 3, 2024 Claude Cookbook recipe connected Claude to the Wolfram Alpha LLM API. That recipe runs on the Python `anthropic` SDK and configures `claude-haiku-5-5`. The reasoning, wrapped in `<thinking>` tags, sat in the first item of the content list, a block whose type is `text`. The request to run the `wolfram_alpha` tool was the second item, a block whose type is `tool_use`.

```
Stop Reason: tool_use
Content: [ContentBlock(text='<thinking>...</thinking>', type='text'), ContentBlockToolUse(..., name='wolfram_alpha', type='tool_use')]
```